Tool output reaches the Claude API as `tool_result` blocks inside a user turn. Each block needs the ID of the tool call it answers, the content, and a boolean that marks an error. In the Anthropic Go SDK, those three values go to `anthropic.NewToolResultBlock(id, content, isError)`, and the finished blocks go to `anthropic.NewUserMessage(blocks...)`. In the rare case that no results were collected, do not send an empty user message.

```go
toolResults = append(toolResults,
    anthropic.NewToolResultBlock(block.ID, result, false))

// after all blocks are handled
if len(toolResults) == 0 {
    break
}
messages = append(messages, anthropic.NewUserMessage(toolResults...))
```